**Does blocking users' mods in Claude Code require writing one?**

The right tool depends on how selective the rule is. Letting certain user-installed mods (code-running plugins) load while turning away the rest, or logging their activity, calls for a policy mod that the organization writes and deploys itself. A blanket ban is simpler and involves no mod authoring. To keep out every mod a user brings, the administrator enables one option on the built-in guard in managed settings, under `pluginConfigs` keyed by `cc-plugin-sec-default@builtin`: `allowManagedModsOnly`.